`user.tool_confirmation`, `user.tool_result` and `user.custom_tool_result` are the tool-result event kinds in Claude Managed Agents, and none of them may appear in `initial_events`, the events sent when a session is created. They are rejected because no agent turn exists at that point. `user.interrupt` is rejected too, as there is no turn for it to stop. The array accepts only `user.message` and `user.define_outcome`.